**Channels in Claude Code plugins**

A channel lets an outside system, such as a chat app, send messages into a Claude Code session. Inside a plugin it has two parts. One is an MCP server from the plugin's own set of servers. The other is an entry under the `channels` key in `.claude-plugin/plugin.json`, which binds to that server and can prompt the user for configuration of its own, such as a bot token.